**Any reaction from JAKALA's own clients to the Claude agent setup?**

Anthropic's JAKALA case study quotes one client, a luxury-cruise account that it does not name. The account described the new way of working as "the feeling that our agency suddenly has the same operational tempo as our revenue management team." The remark refers to the hybrid agent model run by JAKALA, a data and AI company headquartered in Milan. In that model, Claude-based agents reason across account data and propose actions, and a human pod reviews, approves and executes them.